**Worked example: building a question page**

A question page is a web page organized around things customers ask. The content rewrite guide of the seo-ai-visibility skill, part of Anthropic's small-business plugin, recommends the format because customers now ask questions out loud, so such a page performs for people and for machines.

The work starts with collecting questions the owner actually receives. The guide names email, the inbox, quote requests and reviews as places to look, and it cautions that "Invented FAQs read like invented FAQs." One of its sample entries, for an HVAC business, reads:

```
## How much does an AC tune-up cost?

USD 89 for a standard residential system. That covers a full system check,
coil cleaning, refrigerant level, and a written report on anything that
looks likely to fail. Takes about an hour. Second system at the same
address is USD 60.
```

The price arrives immediately, and what it covers follows. That is the guide's rule for these entries: short answer first, detail second. The same logic drives its advice for whole pages, which should answer within two sentences because machines quote openings and readers leave when the answer is absent. The guide says most small-business pages get this backwards, offering three paragraphs of company history before the answer and leaving the phone number in the footer.

Every number in such an entry is subject to the guide's honesty rule, which tells Claude never to write a fact the owner has not confirmed. Figures like USD 89 or USD 60 are what make the entry useful, and the guide notes that this need for detail produces steady pressure to insert plausible numbers. Rewriting, it says, is not inventing.

The last step is to mark the questions and answers up as `FAQPage` schema, on the grounds that the content genuinely is a FAQ.